A support engineer for a webinar-planning tool sees two kinds of failed Zoom connections in her queue. In some, the app asked for a permission it wasn't cleared for. In others, the customer declined on Zoom's permission step. The authentication guide in the Zoom plugin, part of Anthropic's knowledge-work-plugins repository, names an OAuth error for each.

According to the guide, `invalid_scope` means an unauthorized scope was requested, a scope being a named permission such as `recording:read`. The fix is to request only approved scopes, so those tickets go to the developers.

`access_denied` means the user denied permission. The guide's solution is to handle it gracefully, since the error reflects the user's choice.